Writing custom retry logic for refusals is optional on the Claude API and on Claude Models on Google Cloud (Anthropic managed). On those two platforms, a beta parameter can re-run a request declined by Claude Fable 5.2 on a different model. To use it, add the `server-side-fallback-2026-07-01` beta header and set `fallbacks: "default"` in the request to `claude-fable-5-2`.